Technicians using Greta's field-service app stare at a spinner that seems stuck while Claude works out a request. They can't tell whether it's checking parts inventory, pulling a manual, or has crashed. Greta has considered adding a generic "please wait" message.

Streaming in the Messages API offers something more specific. With streaming, an application can show which tool Claude chose as soon as that tool's name arrives. Greta's app could display "Checking inventory" the moment the inventory tool's name comes through. A frozen spinner is one of the problems that commonly appear once basic tool use works, and the Claude Academy course "Tool use with the Messages API" teaches streaming as a technique, with code in the Python SDK.